A user of Anthropic's corporate-legal plugin (repository anthropics/claude-for-legal) who needs to update the entity table, registered agent, filing jurisdictions or annual report calendar finds those items in the Entity Management module of the practice profile. The reporting calendar, disclosure controls and 10-K/10-Q review timing are kept in the Public Company module. House consent format, signatory preferences and committee structure fall under Board & Secretary. Each of the three modules appears in the profile map shown by the `/corporate-legal:customize` skill, which is used to change them.